An OAuth authorization server whose URL contains a path can still be discovered by Claude.ai after the January 8, 2026 deprecation, on one condition. The Model Context Protocol (MCP) server has to supply that URL itself, as an `authorization_servers` value with a path, and path-aware discovery then "works as expected using the PRM-provided URL". That wording comes from Anthropic's draft announcement in anthropics/claude-ai-mcp, which marks the arrangement as recommended. The mechanism that supplies the URL is Protected Resource Metadata (PRM).